To pick out the Excel, PowerPoint, Word, and Outlook sessions of Claude for Microsoft 365 in Compliance API data, match on the start of the `product_surface` value. All four applications use values beginning with `office_agents`, so a prefix check fits better than a comparison with one exact string. For this set of sessions, the Compliance API local session endpoints stopped being beta on September 24, 2026.